**Cloud or self-hosted for a deployment that needs uploaded files and memory?**

*We're choosing an environment for a recurring Claude Managed Agents job and don't want to discover a limit late.*

The files decide it. On a Managed Agents deployment (beta, `managed-agents-2026-04-01`), `file` resources and `github_repository` resources both require a cloud environment.

If you can do without those, a deployment targeting a self-hosted environment can attach `memory_store` resources, with two conditions. The environment must use an SDK worker. You also have to attach the stores through the API or SDK, since the Console's deployment form doesn't offer memory stores for self-hosted environments.